**Q: Trailing newline stripped from an earlier message. Does that invalidate thinking blocks on Claude Haiku 5.5?**

It does not. Claude Haiku 5.5 uses preserved thinking, where the Claude API compares the replayed conversation with the one recorded in each `thinking` block's `signature`. For whitespace, the position decides the outcome:

- Leading or trailing whitespace of a text block is ignored.
- A text block holding nothing but whitespace is ignored.
- Whitespace changed inside the text counts as a difference.

So trimming the ends of a block is safe. Rewrapping a paragraph or removing a blank line between two sentences is an edit, and the thinking blocks after it are dropped (`drop_block`) or the request fails (`error`).